Two different needs lead to two different parts of the Claude API. A developer who has a file that several calls will rely on can upload and manage it with `POST /v1/files` and `GET /v1/files`, the endpoints of the Files API. A developer whose goal is a custom agent skill creates and manages it with `POST /v1/skills` and `GET /v1/skills`, which belong to the Skills API.